**Why a streamed Claude answer never delivers a finished citations list in one delta**

If a text block in a streamed Claude API answer ends up with two citations, the client receives two separate deltas, one for each. The client therefore assembles the list itself: every time a citation comes in, it is appended to `citations` on the `text` block that is open at that moment. This applies to Messages API requests that stream and have citations enabled on their documents. The events to watch for are `content_block_delta` events, and the ones that carry a citation have `delta.type` set to `citations_delta`.